**Q: My `ConfigChange` hook in Claude Code should only care about the project's shared settings file. What do I put in the matcher, a file path?**

The matcher takes a configuration source name, not a path. For the project's `.claude/settings.json`, use `project_settings`. The full set of sources is:

| Matcher | Fires when this changes |
| :- | :- |
| `user_settings` | `~/.claude/settings.json` |
| `project_settings` | `.claude/settings.json` |
| `local_settings` | `.claude/settings.local.json` |
| `policy_settings` | `managed-settings.json`, or a file in `managed-settings.d/` |
| `skills` | A Markdown file in your user or project `.claude/skills/`, `.claude/commands/`, or `.claude/agents/` folder |

Note that `skills` is broader than its name suggests, since command and agent Markdown files fall under it too.